A maintenance lead who also looks after the plant's nightly data exports knows they sometimes fail to arrive. He asks what the first-shift supervisor will see on a morning when a file is missing.

With Claude for Manufacturing, a plugin in Anthropic's claude-plugins-official repository, the supervisor still gets a report. The morning-report run reports gaps rather than failing on them. If last night's export did not land, the run completes anyway and says so at the top. The plugin's scheduling document puts it this way: "A missing export is a finding, not an exception."

The document's reasoning concerns the reader. Silence, stale data and a crashed run all read the same way to a supervisor at 6am: nothing to look at. Reporting gaps is one of three properties it requires of a run that is safe to execute unattended, alongside asking no questions and being idempotent.